`NotificationHookInput` is what a hook callback receives for the `Notification` event in the TypeScript Agent SDK (`@anthropic-ai/claude-agent-sdk`). It extends `BaseHookInput`, the base type holding shared fields such as `session_id` and `cwd`, with three fields. Both `message` and `notification_type` are required strings, while the `title` string is optional and may be missing.

```typescript
type NotificationHookInput = BaseHookInput & {
  hook_event_name: "Notification";
  message: string;
  title?: string;
  notification_type: string;
};
```